During a quarterly tidy-up, Beatriz asks Claude in Slack to list the old HMAC keys in her video company's Cloud Storage project and delete the unused ones. The first attempt goes through the XML API and is refused.

Her connection is a Google Cloud identity in Claude Tag's federated agent access with **Block requests that mint new credentials** on, the default. Agent Proxy then refuses Cloud Storage requests with a query parameter whose name contains `action`, which includes XML API requests for HMAC keys. To list, update, or delete HMAC keys, Claude should use the JSON API.

Some JSON API requests are refused too: those that create HMAC keys, and those that use `POST`, `PUT`, or `PATCH` on IAM or ACL settings. Beatriz's listing and deleting can proceed that way, but creating replacement keys can't. This is current behavior and may change.